# Questions before turning on `file_upload` in the browser toolset

These answers concern the Anthropic Python SDK's browser toolset, `browser_toolset_20260801`, which is used through `client.beta.messages`. `MyBrowser` stands for your driver, a subclass of `BetaAbstractBrowserToolset20260801`, and `backend` is whatever reaches your browser.

**What does the constructor need?** Three options work together: `configs` switches the member on, `confirm` approves calls, and `file_policy` checks paths.

```py
from anthropic.tools.browser import BetaConfirmContext, BetaLocalFilePolicy

def confirm(context: BetaConfirmContext) -> bool:
    if context.member != "file_upload":
        return True
    return ask_person(context)  # your prompt: member, page and input, invisible characters escaped

browser = MyBrowser(
    backend,
    configs={"file_upload": {"enabled": True}},
    confirm=confirm,
    file_policy=BetaLocalFilePolicy(upload_roots=["/task/uploads"], download_dir="/task/downloads"),
)
```

**Is that configuration enough?** Not by itself, because the `MyBrowser` class has to implement `file_upload` as well.

**Can another of the model's tools prepare files in `/task/uploads`?** No. An upload root is a directory that the policy accepts uploads from, and nothing within the model's reach should be able to write there. The path check happens once, before the driver opens the file, so a later write goes unchecked.

**Can downloads be saved in the upload root to keep things together?** They should not be. Point the driver at a single dedicated download directory that is outside every upload root, as `/task/downloads` is outside `/task/uploads`.

**May the model's other tools read the download directory?** Keep it out of their reach. The browser should run in one container or VM per session, with no mounts beyond the upload roots and the download directory, and with no filesystem shared with other tools that the model can call.

**Why so much care?** The `file_upload` member lets the page being browsed read files from the browser host, and pages can try to steer the model's actions.